**What data structure holds a plain JSON schema for Claude structured outputs in each SDK? A cheat sheet would do.**

Structured outputs constrain Claude's response to a schema you send, and each SDK has its own container for a raw one:

| SDK | Container |
|---|---|
| Go | `map[string]any` |
| C# | `Dictionary<string, JsonElement>` |
| Java | `JsonOutputFormat.Schema`, filled by `putAdditionalProperty()` calls |
| TypeScript | plain object literal |

The contents match across languages. Anthropic's example for each one sets four top-level keywords: `type`, `properties`, `required`, and `additionalProperties` with the value `false`. In TypeScript form:

```typescript
{
  type: "object",
  properties: { city: { type: "string" } },
  required: ["city"],
  additionalProperties: false
}
```

Nested objects need `additionalProperties: false` as well, and unsupported schema features return a 400 error.